**Server-side classifier review on cloud providers and gateways**

Server-side classifier review has the server check Claude Code's auto mode actions within the session's model requests. Claude Code v2.1.278 or later asks for it by default, on any plan, when running on Claude Platform on AWS, Amazon Bedrock, Google Cloud's Agent Platform, or Microsoft Foundry. The same default applies whenever `ANTHROPIC_BASE_URL` points at an LLM gateway or proxy. A signed-in Claude apps gateway session has its own minimum, Claude Code v2.1.280 or later.